Two to four sentences is the target length for a good explanation of a financial variance. Within that space the writer should name the real driver instead of writing "higher than expected", put a dollar and percentage figure on each driver, give the cause and not only the outcome, say whether the variance is expected to continue, and identify any follow-up or decision required. These six qualities (concise, specific, quantified, causal, forward-looking and actionable) make up the Narrative Quality Checklist in the variance-analysis skill of Anthropic's finance plugin, from the knowledge-work-plugins repository.